A solo advisor notices that the retirees she courts tend to bring a thick stack of paperwork, while younger prospects bring two PDFs. She asks why the intake tool bothers to read documents side by side rather than simply going down the stack.

The prospect-intake skill in Anthropic's Claude for Financial Advisors plugin gives its own reason. According to the skill, reading a stack of statements one after another is its slowest part, and it slows further as the pile grows, "which is exactly when the advisor is waiting longest." Her retiree with many accounts is the case where sequential reading would cost her the most time. So the skill has Claude send every file to its own `statement-extract` subagent, a helper that reads one document, and launch them all in a single message so the statements are read concurrently.